Users at an organization that had configured Claude Desktop with chat on and Claude Cowork off now get Cowork as well, when the organization runs a current version through Amazon Bedrock, Google Cloud, or Microsoft Foundry. The change comes from unified Claude, which combines chat and Cowork and is on by default there. Anthropic's changelog gives the mechanism: when admins leave `desktopHome` unset, the setting is read as `standard`, the value that enables unified Claude.